A Claude user who wants to work better with AI has three places to start: keep the conversation going past the first reply, question output that looks polished, and tell Claude up front how the collaboration should run. Skill with AI comes in degrees, so most people have room to grow. Anthropic identified these three areas from Claude.ai conversation data in its February 2026 AI Fluency Index report, calling them staying in the conversation, questioning polished outputs and setting the terms of the collaboration.